Ordering supplies for a dental lab means jumping between a vendor's manual and its price page. The developer's first attempt, on `claude-haiku-5-5`, pasted a hand-written list of open pages into each tool result.

The browser use tool (`browser_toolset_20260801`) has a structured channel for this. The application runs the browser, is the source of truth for which tabs exist, and reports them in a `browser_state` content block inside the `tool_result`:

```json
{
  "type": "browser_state",
  "tabs": [
    {
      "tab_id": "tab-1",
      "title": "Documentation",
      "url": "https://example.com/docs",
      "active": true
    },
    { "tab_id": "tab-2", "title": "Pricing", "url": "https://example.com/pricing" }
  ]
}
```

Besides `type` and the `tabs` array, the block can carry an optional `state_changes` array for side effects of the call. The JSON itself never reaches Claude. The API renders text from it, and Claude then addresses a tab by its `tab_id`, such as `tab-2`.